**Structure-based chunking**

Structure-based chunking splits a document on structural elements, such as markdown headers, so that the chunks used in a RAG (Retrieval Augmented Generation) pipeline align with the document's natural organization. According to the Claude Academy course "Claude with Amazon Bedrock", it can produce excellent results when documents have consistent formatting. The method requires guarantees about document structure, and it won't work reliably with plain text files or inconsistently formatted documents.